**Do fallback credit tokens work with batch jobs?**

*We push a big nightly workload through Claude's batch processing, and a few requests get refused. Could we collect the credit tokens from those results? Or go the other way, and gather tokens from live traffic to spend in a batch?*

Neither plan works. Batch processing doesn't hand back fallback credit tokens on refusals, and it doesn't redeem them either.

Fallback credit is the beta feature (`fallback-credit-2026-07-01`) that lets a retry on another model pay the cache read price for what the first model read from its cache. To use it, send the first request and the retry as Messages API calls outside a batch, with the beta on both, and make the retry within 5 minutes with the `fallback_credit_token` from `stop_details`.